**We reach Claude through Google Cloud, the Anthropic-managed option. What URL and auth do I use to look up a dream there?**

Use `claude.googleapis.com`, with your Google Cloud project and workspace ID in the path and `/invoke/v1/dreams/$DREAM_ID` at the end. The location segment is `global`. For authentication, pass an access token from `gcloud auth application-default print-access-token` as the bearer token.

```bash
curl https://claude.googleapis.com/v1/projects/$ANTHROPIC_GOOGLE_CLOUD_PROJECT/locations/global/workspaces/$ANTHROPIC_GOOGLE_CLOUD_WORKSPACE_ID/invoke/v1/dreams/$DREAM_ID \
    -H 'anthropic-version: 2026-10-21' \
    -H 'anthropic-beta: dreaming-2026-04-21' \
    -H "Authorization: Bearer $(gcloud auth application-default print-access-token)"
```

The call retrieves the dream, an asynchronous job that reorganizes a memory store, so you can check its status, output store and token usage. As a research-preview API, Dreams may change shape without the deprecation period of stable endpoints.